**Same call ID in two idle events: is the Managed Agents session asking me to retry?**

*We use async tools, and our custom tool creates a ticket each time it runs.*

No retry is being requested. In a Claude Managed Agents (beta) session with async tools, several `session.status_idle` events can list the same tool call in `stop_reason.event_ids`. Run each call only once, for example by keeping a set of the call IDs you've already handled.

The server won't flag a duplicate answer for you: it accepts a second `user.custom_tool_result` for the same call, but that result has no effect. Custom tools run in your system, so a second run would create a second ticket while its result changed nothing in the session. Check the ID before you execute the tool.